**Worked example: choosing streaming settings for a three-tool Claude API assistant**

A developer builds a report-writing assistant in Python. The chat endpoint calls `client.messages.stream(...)` with three tools: the server tool `web_search`, a small user-defined `search_database` tool and a user-defined `write_file` tool. The question is which of them get `eager_input_streaming: true`, the setting that switches off input buffering for one tool.

**`write_file`: set it.** The request is streamed and the tool is user-defined, so the recommended default applies. The field goes at the top level, outside `input_schema`:

```json
{
  "name": "write_file",
  "description": "Write text to a file",
  "eager_input_streaming": true,
  "input_schema": {
    "type": "object",
    "properties": {
      "path": {"type": "string"},
      "contents": {"type": "string", "description": "Full file contents"}
    },
    "required": ["path", "contents"]
  }
}
```

Report text now streams while Claude generates it, starting immediately and in longer fragments. The API stops validating the parameter, so the developer adds handling for invalid JSON. A client unable to handle it should leave the flag off.

**`search_database`: set it too.** The default covers each user-defined tool in a streamed request, whether streaming comes from `client.messages.stream(...)`, `stream=True` or the Tool Runner (beta) with streaming on.

**`web_search`: leave it alone.** The field is not valid on server tools, which also include `code_execution` and `mcp_toolset`.

Two follow-ups arise. A nightly job makes non-streaming requests with the same tools; the flag is ignored there and should not be set. The developer also considers adding `strict: true` to `write_file`. On Claude Opus 5.6 and Claude Sonnet 5.6 that combination is still checked, and the input may come in one piece at the end.